Claude Ship is a product that Anthropic introduced for handling pull requests, the proposed code changes that developers submit for review. With Claude Ship, Claude can do three things with a pull request: review it, fix it, and approve it. Approval has a condition, since Claude approves only the pull requests that a team's policy allows. Anthropic's product update "Introducing Claude Ship" opens with the line "Open a pull request and get back to building."